**Q: Doesn't the FDA/NIH protocol template in Anthropic's clinical-trial-protocol skill make a DSMB mandatory for every trial?**

It does not single out one body. Section 10.1.6, "Safety Oversight", of `FDA-Clinical-Protocol-Template.md` says that appropriate safety oversight should be used for each trial, and that this could include a Safety Monitoring Committee (SMC), a Data Safety Monitoring Board (DSMB), a Safety Assessment Committee, and/or an Independent Safety Monitor (ISM). A DSMB is one of four listed options, and the "and/or" allows them to be combined. The template also calls independent oversight an important component for ensuring human subjects' protection and data integrity, and says it should be considered for each study.